The site reliability lead at a payments startup traces a string of surprise configuration changes to the most senior person involved: the CTO, who is an organization owner and likes to adjust Claude's Slack settings directly. The lead wants a guard that also applies to owners.

Claude Tag read-only mode works that way. This organization setting makes claude.ai and Slack refuse certain kinds of change by any person, and being an organization owner earns no exemption. Covered changes include turning Claude on or off, changing setting values such as the model, and disconnecting a Slack workspace in claude.ai.

Owners do control the mode itself: an owner turns **API / Terraform read-only mode** on or off in claude.ai. While it stays on, the CTO's setting changes need to go through the pipeline that calls the Claude Tag API (beta, Claude Enterprise organizations only).